The Claude desktop app provides three ways of working with Claude. Chat is for working turn by turn. Cowork is for handing work off to Claude. Claude Code is for building software. Claude Academy's Claude 101 course explores the desktop app and these three modes of work in the lesson that follows "Getting better results."